To fit an AI policy draft to a team, Claude needs to know what is approved, conditional or a red line (`## Use case registry`), what an existing policy says (`## AI policy commitments`), what vendors must provide (`## Vendor AI governance`), and who approves and escalates (`## Governance team and escalation`). It also draws on `## Company profile` for the Builder, Deployer or Both role, regulatory footprint, external commitments and practice setting. The lawyer or non-lawyer role in `## Who's using this` sets the header and "adopt this" framing. These six practice-profile headings drive policy-starter, in Anthropic's ai-governance-legal plugin.